**Q: First tool call for a pricing task in the commerce-agents merchant agent?**

`get_pricing_context`. The pricing-promotions skill in Anthropic's anthropics/commerce-agents repository tells Claude to read it for each listing first, so a request that touches several listings means reading the context for every one of them. The tool returns:

- the current price
- the cost and `margin_pct`
- the allowed range
- the two caps, `max_price_delta_pct` for a permanent move and `max_promotion_discount_pct` for a promotion's depth
- `demand_signal`

Later steps in the skill draw on these values. Claude is told to state the caps before giving a figure, to quote `margin_pct` rather than compute a margin, and to draw the expected effect of a move from `demand_signal` or pace figures.